**Persisted approval (MCP Skills extension)**

Persisted approval is a user's approval of a skill that the host stores and reuses. In the MCP Skills extension (`io.modelcontextprotocol/skills`), it MUST bind to the complete set of file URIs and digests for that skill. Any changed file, added file or removed file revokes it. Once it has been revoked, the host MUST obtain approval again before loading or executing.